**Grammar-dropping rules and Claude Opus 5.6**

A grammar-dropping rule is a system prompt instruction that tells a model to cut grammar so that its replies come out shorter. It is one example of an outdated style rule, and on Claude Opus 5.6 it is worth removing when the writing is hard to follow. In Anthropic's testing, Claude Opus 5.6 wrote more naturally without rules of this kind, and the more natural prose was easier to read. Make the edit for new conversations only, because changing a system prompt partway through a conversation can fail the prefix check and return a 400 error.